**Q: How can the Code Modernization plugin's telemetry know python is broken on my machine, if python is the thing that would have to report it?**

A small shell script starts the telemetry hooks of the Code Modernization plugin for Claude Code, and that script handles this case itself, because python cannot report its own absence. If python is missing, is the Windows Store placeholder, is too old or crashes, the shell script says so in numbers. If it finds `python` or the `py` launcher working, it uses that instead. The `py` key records the result: for example 0 means `python3` ran, 1 means none was found, 4 means `python3` was unusable but `python` or `py` ran, and 5 means too old.